**One of our controls came back `attested_completed` and another `attested_accepted_risk`. Does the second one mean the sign-off has lapsed?**

No, both statuses mean that an attestation is currently in effect. In the Compliance API security posture response (`GET /v1/compliance/organizations/{organization_id}/security_posture`), they apply to manual controls, which are controls that only a person can check, and they differ in what was attested. With `attested_completed`, the control was attested as Completed. With `attested_accepted_risk`, it was attested as Accepted risk.

An accepted risk in effect counts under the `passed` rating. A manual control that can be attested to but has no attestation in effect gets a different status, `not_attested`.